**Can Claude find products with missing data in my Merchkit catalog?**

Yes. The Merchkit plugin in the Claude marketplace lets you search and inspect your catalog through Claude, and finding data gaps is one of the uses its listing names. You can look up products and gaps in three ways: by SKU, by attribute value, or by missing data. The search reaches across products, variants, images, vendors and categories, so a gap in a variant or an image record is within scope as well as one on the main product. Merchkit is an AI-Native product catalog, and the plugin works against your live catalog in conversation.